A corporate development manager wants one picture showing what share of a target company's sales comes from each product line, in colors she chooses. In the fsi-strip-profile skill, from the investment-banking plugin of Anthropic's anthropics/financial-services repository, product mix is paired with a pie chart with percentages. The skill's example in PptxGenJS, the JavaScript library it uses for slides, calls `pptx.charts.PIE` with `showPercent: true`, `showLegend: true` and `legendPos: 'r'`. Slice colors come from `chartColors`, an array of hex codes.

```javascript
slide.addChart(pptx.charts.PIE, [{
  name: 'Product Mix',
  labels: ['Footwear', 'Apparel', 'Equipment'],
  values: [68, 29, 3]
}], {
  x: 5.0, y: 4.1, w: 4.5, h: 3.0,
  showPercent: true, showLegend: true, legendPos: 'r',
  chartColors: ['FF6B35', '2C2C2C', '4A4A4A']
});
```

The labels and values are sample data, with three colors for three slices.